Canceling a deletion is only half of one repair in the Enterprise Frontier Safeguards (EFS) beta, since AWS keeps the rescued key switched off until you enable it. The cancellation has to happen inside the selected 7-to-30-day wait; miss it, and the key is deleted and its encrypted data can't be read by anyone. A key that was merely disabled needs only re-enabling. Both situations break reads and writes on a customer-owned Amazon S3 bucket, so for as long as the bucket is kept, neither should be done to the bucket's KMS key.